For a Claude Managed Agent to appear in Linear's @-picker, the Linear workspace needs an app user, and the bridge in the anthropics/claude-quickstarts Linear example has to post its replies as that app through the OAuth token. Using a personal `LINEAR_API_KEY` does not create such a user. The app user comes from the OAuth request, which asks for `scope=app:assignable,app:mentionable` and adds the parameter that the setup guide singles out, `actor=app`.